# Two Calls the hiring-screener Skill Leaves to People: A Comparison

In Anthropic's small-business plugin, part of the GitHub repository anthropics/knowledge-work-plugins, the hiring-screener skill's gotchas file describes two decisions Claude is told not to make: who gets hired, and how a new hire is classified when the answer is genuinely unclear. The instructions differ in their reasons and in who takes over.

| | Choosing the hire | Unclear classification |
|---|---|---|
| Claude's part | It presents candidates ranked by the rubric (the weighted scoring criteria), with evidence for every score. | It says that the classification is unclear. |
| What Claude avoids | It does not name the person to hire. | It does not pick a classification itself. |
| Who takes it from there | The owner decides. | The owner is pointed to their accountant. |

The case for leaving the hire to the owner rests on knowledge. A resume does not record a reference the owner trusts, the candidate's fit with the crew, or what took place in the interview. Claude is still expected to contribute more than bare numbers. In the file's good example, which uses sample candidates, the scores are Marcus 89, Dana 84 and Priya 81, and the message adds that Dana is lower on rooftop work but higher on customer contact, "which you weighted at 20." Whether that is the bigger gap on the crew is left for the owner to judge.

The case on classification rests on consequences. The file says that pay rate, classification and start date all have legal and tax effects, that a misclassification surfacing six months on is costly, and that nobody by then recalls who entered it. The two questions it names are employee versus contractor and exempt versus non-exempt.